To see which plugin marketplaces hold an organization's Plugins, a caller of the Claude API needs a listing that reaches beyond the marketplaces the organization owns, since members can have personal ones too. One request covers both groups and puts the newest marketplace at the top:

```
GET /v1/organizations/plugin_marketplaces
```

This request is the List Plugin Marketplaces endpoint.